**Q: I'm new to this API. A user had Claude make a slide deck in a chat, but when I fetch the messages I don't see the deck under `files`. Where did it go?**

Look in `generated_files`. The Get chat messages endpoint of Anthropic's Compliance API keeps two separate lists on each message. The `files` list holds uploads attached to the message. The `generated_files` list holds downloadable files that the assistant created through tool use, such as a PDF, a spreadsheet or a slide deck.

Generated files have their own download endpoint, which takes the entry's `id`, such as `claude_gen_file_abc123`:

```
GET /v1/compliance/apps/chats/generated-files/{claude_gen_file_id}/content
```

Uploads are downloaded from a different path, `GET /v1/compliance/apps/chats/files/{claude_file_id}/content`. Either list can be null on a given message.